A product manager at a marketplace startup has to choose a model for a chat feature that sellers will use live, and she worries that a smart model may answer too slowly while a fast one may answer poorly. Shopify faced a comparable choice. According to Anthropic's enterprise AI transformation guide for retail, Shopify, the global e-commerce platform powering millions of merchants, evaluated multiple AI providers and selected Claude. Two reasons are given: Claude's reasoning capabilities, and its balance between latency (how long a reply takes) and quality. The guide calls that balance critical for real-time merchant interactions. Shopify then used Claude to power Sidekick, its AI assistant for conversational commerce guidance.